`inferenceIdpAuthFlow` is a configuration key for Claude Desktop on third-party (3P), the deployment in which the app sends model requests to a provider that an organization configures, such as its own LLM gateway. The key is an enum, available since version 2.7032.0, and it decides how a user's sign-in at the organization's identity provider runs. It accepts two values. `browser`, the default, runs the sign-in in the system browser. `broker` hands the sign-in to the operating system's Microsoft Entra broker.